Members' email addresses and their records in Claude Academy, Anthropic's site of courses on using Claude, are readable by whoever has the key for the Admin API's enrollments endpoint. A secrets manager is therefore the place for that credential, the Enterprise Admin API key carrying `read:academy`. At run time, Anthropic's sample code picks it up from the environment variable `ANTHROPIC_API_KEY`. Claude Enterprise developers who reach the endpoint with an SDK or with the `ant` CLI also need the latest version installed.